**Getting the whole response after streaming in Go**

We stream our Messages API calls, but a later step in the service needs Claude's complete reply as one object. What is the pattern for that in the Anthropic Go SDK?

**Answer:** Accumulate the events into a message. Declare an empty `anthropic.Message{}`, then pass each event to its `Accumulate` method inside the `stream.Next()` loop:

```go
stream := client.Messages.NewStreaming(ctx, params)
defer stream.Close()
message := anthropic.Message{}
for stream.Next() {
    if err := message.Accumulate(stream.Current()); err != nil { log.Fatal(err) }
}
if err := stream.Err(); err != nil { log.Fatal(err) }
// message.Content now has the complete response
```

Two errors need checking. `Accumulate` returns one on each call, and `stream.Err()` reports stream errors after the loop. With both checks passed, hand `message.Content` to your later step.